Sofia is connecting a restaurant's reservation functions to Claude. Her prototype asks Claude to write "CALL book_table" in its reply and then scans the prose for that phrase, which misses arguments often.

When tools are declared in a Claude Messages API request, the model's calls arrive as `tool_use` blocks in the response `content`. Each has an `id`, a `name`, an `input` map of arguments, and a `caller` that defaults to `{"type":"direct"}`. With placeholder values:

```json
{"type": "tool_use", "id": "<call id>", "name": "book_table",
 "input": {"party_size": 4}, "caller": {"type": "direct"}}
```

Sofia routes on `name` and reads arguments from `input`. When the call is to a member of a toolset, the optional `toolset_name` gives the toolset family; it is 1 to 64 characters matching `^[a-zA-Z0-9_-]+$`, and her code should accept it being absent or null.